A computational chemist has one binder design program installed and plans to make every candidate with it. The binder-gauntlet step catalogue in Anthropic's `anthropics/life-sciences` repository asks for more: at least two different backbone generators across the campaign. Its examples are RFdiffusion or a successor, BindCraft, PXDesign, BoltzGen, Proteina-Complexa, the ESM cookbook's gradient-guided design through ESMFold2, or another open generator that is installed. He therefore installs a second generator and adds its command line to `TOOLS.md`, the file that records each tool's invocation on his machine. One detail affects the next step. Some of these generators design the sequence as well as the backbone. For a batch made by such a tool, step 2, sequence design, becomes a redesign or is skipped for that batch.